A software company runs an agent on Claude Managed Agents that labels incoming bug reports in its issue tracker. The tracker exposes an OAuth-protected MCP (Model Context Protocol) server, and the lead engineer connected it with her personal token. Every label now appears under her name, and she has to rotate the token by hand.

Workload authorization grants (WAG) address both problems. They belong to agent identity in Managed Agents and let the agent reach the MCP server as itself rather than as the developer. She has no token or secret to create, keep, or rotate. She adds a `wag` credential to a vault and registers her organization's issuer URL with the server's authorization server, which must support WAG.

The feature is in beta on the Claude API, by request, and builds on the Workload Authorization Grant draft specification (draft-carleton-workload-authz-grant).